**Q: I read that anyone on Safari has to be on version 17 to share a screen through the Zoom Meeting SDK for Web. Does that hold for every setup?**

A: Not for every setup, because it depends on which of the SDK's two views your app uses. According to the screen sharing recommendations in the browser-support reference of the Zoom plugin for Claude (anthropics/knowledge-work-plugins), Safari users need macOS Sonoma and Safari 17+ for Client View, while Component View works on earlier Safari versions. One rule applies to both views: sending a screen share works in desktop browsers only, so participants on iOS and Android browsers cannot send one.